**Q: Had the "deploy infrastructure first" behavior in the re:Invent 2025 coding agent demo been proven to work?**

Not according to the ONBOARDING.md guide of Anthropic's riv2025-long-horizon-coding-agent-demo repository, which marked the CDK-first deployment flow as not yet validated. CDK is the AWS tool that the project uses to define and deploy infrastructure. The prompt changes enforcing "wait for CDK deploy before writing handlers" were committed in `3744400`, but as of 2026-02-20 they had not been tested in a live run. The guide's judgment was that the changes looked right but might have edge cases. It advised watching the next live run closely for SSM (Parameter Store) polling activity in CloudWatch. The repository is now archived and no longer maintained.